**My post-deploy script usually runs `curl` against every new hostname. What should it hit for our Claude Enterprise MCP tunnel?**

Leave the tunnel out of that script. The tunnel domain, a name like `abc123.tunnel.anthropic.com`, accepts requests from Claude alone, so neither `curl` nor a web browser can tell you whether the tunnel works.

Test from Claude instead. With a route named `docs` and a server path of `/mcp`, an Owner adds this URL under **Organization settings > Connectors** in claude.ai:

```
https://docs.abc123.tunnel.anthropic.com/mcp
```

Then use the connector from Claude so that it calls a tool on your Model Context Protocol (MCP) server. Both setup routes, Helm on Kubernetes and Docker Compose on a Linux host, include testing a tool call.